**Q: I'm planning to paste our full engineering handbook into CLAUDE.md so Claude Code has everything. More is better, right?**

Not for this file. A Claude Code `CLAUDE.md` file should stay under two screens long, because it is a cheat sheet, not documentation.

`CLAUDE.md` is the project file that the `/init` command writes after Claude reads your project structure, and every future session in that repo starts from it automatically. What belongs in it is your build commands, architecture, and conventions, such as "we use pnpm, not npm." When Claude needs a longer document for one particular task, type `@` followed by the file path in your prompt, for example `@docs/design-system.md`, and Claude pulls that file directly into context.